The team behind an invoice-extraction tool spent a month tuning a prompt that lifted their eval score nicely. Now they are migrating to a current Claude model to cut costs, and they have already counted that lift in their projections for the new model.

The projection is unsafe, because prompt wins do not transfer across models. On representative benchmark evals, measured prompt gains of +30 and +15 points on two model families were each specific to the model they were tuned on. One newer model's failure mode could not be addressed through the prompt at all.

The team should treat the old gain as belonging to the old model. In an eval-driven cost-reduction search, they settle on a model first, freeze it, and then hillclimb the prompt (edit, score, repeat) on that model. The gain they can claim is the one re-measured on their own eval.